# Decision Guide: Choosing a Workspace Tool in the Relativity Plugin for Claude

The Relativity plugin for Claude works with RelativityOne through 24 listed tools, each named with the prefix `relone_`. Five of them manage RelativityOne workspaces, and two more concern the jobs that create workspaces. The questions below lead from a goal to the tool whose name fits it.

**Is the goal to look at existing workspaces?**
Choose `relone_list_workspaces` for the plural listing. Choose `relone_get_workspace` when the request names a single workspace.

**Is the goal to see templates?**
Workspace templates have a listing tool of their own, `relone_list_workspace_templates`.

**Does the workspace need to be created or changed?**
A new workspace calls for `relone_create_workspace`. A change to an existing one calls for `relone_edit_workspace`.

**Is the question about a creation job?**
Two companions to `relone_create_workspace` cover this case. Their names share the ending `workspace_create_job` and differ in the verb:

```
relone_get_workspace_create_job
relone_wait_for_workspace_create_job
```

The first is named for getting the job and the second for waiting on it. A question about the job points to one of these two, whereas a question about the workspace itself points to `relone_get_workspace`.

**Is the question about something other than a workspace?**
The seven tools above leave seventeen others in the Relativity plugin's list of 24. Among them are `relone_connection_status`, named for the status of the connection, and `relone_list_object_types`, named for listing object types. Neither of those two has "workspace" in its name, but both carry the same `relone_` prefix as the workspace tools.